A "command not found" error for a JSON tool stops the launch script at a pet-insurance quoting service. The developer adds that tool to the container image, rebuilds, and sees the same failure.

The fix went to the wrong side. In the spawn-script example for self-hosted Claude Managed Agents (beta), the `ant` CLI poller calls the script on the host, before any sandbox exists. The script uses `jq` there to read the claimed work item from standard input:

```bash
ANTHROPIC_WORK_SECRET="$(jq -r '.secret // empty')"
```

So `jq` has to be installed on the poller host. The sandbox has a separate requirement: its base image must provide `/bin/bash`. The image build also calls `curl`, but only to download `ant`.